Task budgets, the Messages API beta that gives Claude an advisory token allowance for an agentic loop, have one shared model list on Claude Models on Google Cloud (Anthropic managed), Claude Models on Google Cloud (Google managed) and Microsoft Foundry (hosted on Anthropic). The list is Claude Fable 5.2, Claude Mythos 5.2, Claude Fable 5.1, Claude Mythos 5.1, Claude Fable 5, Claude Mythos 5, Claude Opus 5.6, Claude Opus 5.5, Claude Opus 5, Claude Opus 4.8, Claude Opus 4.7, Claude Sonnet 5.6, Claude Sonnet 5.5 and Claude Haiku 5.5.